**Lecture excerpt: letting Claude choose the query while you control the search**

Some content changes too often to fetch in advance, such as stock levels or today's timetable. For that case, a custom tool returns `search_result` blocks (text tagged with a source and title) at runtime, and Claude cites them in its reply. This is dynamic RAG. Content you have already retrieved or cached can skip the tool and sit at the top level of a user message; citations come automatically on either path once enabled.

On the Claude Messages API with the Python SDK, the tool is a plain dictionary with three parts: a `name`, a `description`, and an `input_schema` for its arguments.

```python
knowledge_base_tool = {
    "name": "search_knowledge_base",
    "description": "Search the company knowledge base for information",
    "input_schema": {
        "type": "object",
        "properties": {"query": {"type": "string", "description": "The search query"}},
        "required": ["query"],
    },
}

response = client.messages.create(
    model="claude-opus-5",
    max_tokens=1024,
    tools=[knowledge_base_tool],
    tool_choice={
        "type": "tool",
        "name": "search_knowledge_base",
        "disable_parallel_tool_use": True,
    },
    messages=messages,
)

tool_use = next((block for block in response.content if block.type == "tool_use"), None)
```

Notice the division of labour. The `tools` list tells claude-opus-5 what it may call. The `tool_choice` value removes the option of skipping retrieval, since it names the tool outright. Claude supplies the search string, which your code reads from `tool_use.input["query"]` and feeds to its own search backend.

The final line guards against a common slip. A `tool_use` block can appear after other blocks, so the code scans `response.content` for it rather than trusting position zero.